**When a Claude agent stops talking mid-task**

A person asks an agent to find a bug, and the agent calls tool after tool without showing any text. Meanwhile the person waits with no news. On the Claude API, the fix is to track how many tool-calling steps have passed in silence and to ask Claude for an update only once several have gone by, so that no reminder is sent unnecessarily. The request travels as a turn-scoped system message, whose instruction ends at the next user message. This technique, reminding a quiet agent to send progress updates, is in beta.